Mariana runs a small furniture shop online and notices orders being filled in by something that moves through the checkout like a person but isn't one. A customer tells her, "I asked Claude to do it for me." She wants to know what is actually visiting her site.

What she is seeing may be agentic browser use. Some Claude products, including Claude Duet, can use a browser hosted by Anthropic to complete tasks at a user's direction. The person gives Claude the task, and Claude carries it out through that hosted browser.

Mariana can confirm this in her logs. Requests from these hosted browsers carry the `Claude-Agent` token in the User-Agent header and come from the IP addresses listed under Claude-Agent at https://claude.com/.well-known/sail. Since anyone can send that header, the IP check is what shows the traffic is genuine.